While writing a small HTTP wrapper for her team, Aisha wants to know which extra headers her upload function for the Claude API should expose as settings, beyond authentication and content type.

The Upload File endpoint, `POST /v1/files`, lists two headers, and both are optional strings: `anthropic-version` and `anthropic-workspace-id`. Her wrapper can accept each as an optional argument and add it only when the caller supplies a value. The documented curl examples set `anthropic-version: 2026-10-21`, and the Claude Platform on AWS example also sends a workspace ID:

```bash
    -H 'anthropic-version: 2026-10-21' \
    -H "anthropic-workspace-id: $ANTHROPIC_AWS_WORKSPACE_ID" \
```

Aisha types both parameters as strings and leaves them unset by default.